`deployment_run.*` and `deployment.*` are the webhook event families for scheduled deployments in Claude Managed Agents (beta), which run an agent on a cron schedule. The `deployment_run.*` events report the outcome of each scheduled run: started, succeeded or failed. The `deployment.*` events report lifecycle changes: created, updated, paused, unpaused, archived or deleted. Together they let an application react without polling. A manual run, triggered on demand, emits no `deployment_run.*` event.